An insurance quote assistant's engineer notices that conversation records and case files pile up in the company's Amazon S3 bucket, unread. He wants those copies to stop, while the sealed safety records keep arriving as before.

Claude Platform handles this with one setting of Enterprise Frontier Safeguards (EFS), which is in beta. On the workspace's Data retention page in the Claude Console, he finds **Safety Case and Transcript storage** and selects **Not copied to your storage**. Only Transcripts and Safety Cases stop; Sealed Safety Data still goes to the bucket.

Because the bucket still receives Sealed Safety Data, he leaves the other retirement steps alone. He doesn't delete the storage destination, and he doesn't remove the bucket's IAM roles. Any open Safety Cases should be answered and closed before he makes the change.